**After I made my weather tool callable only from Claude's code, an old request that pins that tool began failing with `invalid_request_error`. What connects the two?**

The pin is the `tool_choice` parameter, and it conflicts with your new `allowed_callers` setting, the field that says who may call a tool. With programmatic tool calling on the Claude API (code execution tool `code_execution_20260120` or later), `tool_choice` cannot name a tool whose `allowed_callers` omits `"direct"`.

There are two ways out. If you still want to name the weather tool in `tool_choice`, add `"direct"` to that tool's `allowed_callers`. If calling it from code is what you want, remove the tool from `tool_choice` and let Claude invoke it from its script.